Oliver's prototype on Claude Managed Agents has grown awkward. One script starts several agents and passes work between them by hand, and a timer repeatedly asks whether anything has finished. He uses an Anthropic TypeScript SDK version from April 2026 and wonders what a newer one offers.

Version 0.95.0, released on 2026-05-06, added support for four Managed Agents capabilities: multiagents, outcomes, webhooks and vault validation. Multiagents are the feature to consider for his hand-made coordination, and webhooks for his polling timer.

His next step is shipping the prototype, and for that a later release matters. Version 0.104.0, released on 2026-06-09, added support for Managed Agents deployments and for environment variable credentials. Upgrading the TypeScript SDK to 0.104.0 or later covers all six additions.